Noor is building a Swift application for architects. It needs to reach three services made by partner firms, one written in Python, one in Go and one in Java, and she has started drafting a separate adapter for each.

If those services are Model Context Protocol (MCP) servers, meaning programs that expose tools, resources, and prompts, she needs an MCP client, an application that connects to MCP servers. All official MCP SDKs support building clients that can connect to any MCP server, so her client's language does not have to match the language of the servers. Noor can build it with the official Swift SDK at github.com/modelcontextprotocol/swift-sdk. One check remains: SDKs adopt new protocol revisions on their own schedules, so she should confirm in the Swift SDK's documentation which revisions it supports.